Two teams are filling in one policy template. A property-listing writer serves Claude to real-estate agencies through Amazon Bedrock, and one agency will keep retained prompts and responses in its own storage. The agency's admin typed in the agency's account number and picked the Region the agency normally uses.

Both choices need another look under Enterprise Frontier Safeguards (EFS), which keeps retained data in customer-controlled storage for the models it covers. The listing company is the platform and the agency is its end customer. Whichever party holds the S3 bucket and KMS key creates them by following AWS's bucket and key instructions, with these settings:

- **Region:** the one where the platform will create the agency's Bedrock project.
- **`aws:SourceAccount`:** the platform's AWS account ID, in both the bucket policy and the key policy. The agency's ID is the wrong value even though the agency holds the bucket.